**The self-hosted Claude Managed Agents release offers both Compose files and Helm charts. I've always treated those as two equivalent ways to deploy the same thing, so can I just pick whichever my team knows better?**

They aren't interchangeable here, so choose by purpose. The Docker Compose stack exists for development: it puts the server, its PostgreSQL database and the workers on a single machine, it serves plain HTTP, and it is not for production.

When you move to production, Anthropic recommends the two Helm charts in the release, which you deploy on Kubernetes. A team that is comfortable with Compose can use it to try agents and run sessions locally, but should plan on Kubernetes and the Helm charts for the production deployment.